**`tool_result` blocks and deferred code execution results**

`tool_result` blocks are how a developer returns the output of client tools, the tools that run in the developer's own environment, to the Claude API. They also affect timing for the code execution tool. If the model calls a client tool alongside code execution, the API response contains the code execution call but not its result. That result is delivered in a later response, once the developer has sent back the `tool_result` blocks for the client tools.